Your MCP servers can receive requests that a forward proxy originates itself, and that proxy can read the setup token as well as the connect token, under one particular configuration of MCP tunnels in Claude Enterprise. Weigh this when deciding what a TLS-intercepting proxy should inspect. The configuration in question is inspecting all of the tunnel stack's connections rather than exempting the tunnel client.